**`/background` and sandboxed commands**

The `/background` command in Claude Code gained a check in version 2.1.353, released December 18, 2026. When a sandboxed command was running and would lose its network access, `/background` asked the user first instead of going ahead. The question was tied to that condition: a running sandboxed command whose network access would be lost.